**Q: We list Anthropic's review notices through the beta Compliance API, and I suspect one of our API keys isn't seeing all of them. What decides which notices come back?**

Two conditions apply to List Review Notices on the Claude Platform. First, it lists Anthropic's notices to the organizations that the API key can reach. Second, a notice is returned only if the key can read every review case in that notice's `case_ids`. If a notice names several cases and the key can't read even one of them, the notice is left out of the results.

```
GET /v1/compliance/review/notices
```

The notices that do come back are sorted newest first by default.